**An authenticated `tools/list` result marked `"public"`**

`tools/list` is one of the Model Context Protocol (MCP) operations whose results carry caching hints. Consider an authenticated call that returns:

```
{ tools: [...], ttlMs: 300000, cacheScope: "public" }
```

Under the 2026-07-28 specification, a client may cache this result and share it outside the authorization context of the initial request. In practice, requests made with different access tokens can draw on the same cache, even though the original call was authenticated with just one of them.